**Putting the offline package in place once the standard one is gone**

As soon as the standard Claude Desktop on third-party (3P) package has been removed from a Windows device, the offline `.msix` has to be provisioned without delay. The method depends on the account in use. An administrator in an elevated session runs:

```powershell
Add-AppxProvisionedPackage -Online -PackagePath <path to offline .msix> -SkipLicense
```

Under the system account, the tool is Anthropic's Intune script, called as `Install-Claude.ps1 -MsixPath <path to offline .msix>`.